Location formats in Claude API citations, the references that point from a claim to a place in your documents, vary with the type of document being cited. A PDF citation gives a page number range, 1-indexed. A plain text citation gives a character index range, 0-indexed. A custom content citation gives a content block index range, also 0-indexed, which corresponds to the original content list you provided. End values in all three are exclusive.